Whether an application can use web tools or fast mode on a self-hosted Claude Managed Agents server isn't settled by the server alone. Before you move such an application from the hosted service, look at where your server sends its model requests as well, because features like these also depend on your choice of inference provider.